A junior developer at an architecture studio keeps a spreadsheet of the studio's MCP servers, with columns for display name, web address and identifier. He is writing a lookup script and cannot tell which column belongs at the end of the request URL.

The identifier column is the right one. In the Claude API's Get Connector endpoint, `GET /v1/organizations/connectors/{connector_id}`, the path parameter `connector_id` is a string holding the Connector's ID, and that ID is prefixed `mcpsrv_`. A Connector is a remote MCP server that the organization has added. The prefix gives his script a simple check: a value that does not begin with `mcpsrv_` came from the wrong column.

The request also needs the header `anthropic-beta: ce-connectors-2026-09-16`. The Connectors API is in beta and serves Claude Enterprise organizations only, excluding Claude Platform (Claude Console) organizations and organizations with HIPAA readiness enabled.